**I'm new to this. My agent finished its task and went quiet, and now I have a follow-up for it. Is there a special resume call, or do I create another session?**

You need neither. Sessions in Claude Managed Agents (beta) persist between interactions, so you continue an idle one by sending it a normal `user.message` event, the same event type that starts work. In Python:

```python
client.beta.sessions.events.send(
    session.id,
    events=[
        {
            "type": "user.message",
            "content": [
                {
                    "type": "text",
                    "text": "Now run the tests against the changes you made earlier.",
                },
            ],
        },
    ],
)
```

In production, save the session's ID and pass that stored value as the first argument when you come back.